**A branch name with a slash in it**

Sofia's team names branches like `release/stable`. She is submitting their Claude plugin for support-ticket triage to Anthropic's directory and was about to paste a GitHub folder link from her browser so the form would fill itself in.

When the branch name contains a slash, the folder link is the wrong input. On the **Source** step in the developer portal at claude.ai/directory/manage, she has two correct options. She can type `release/stable` into the **Branch or tag** field, which sets the branch the directory follows for new versions. Or she can put the branch into **Repository** using the form `owner/repo@branch`:

```
owner/repo@release/stable
```

Either way she enters the name by hand instead of pasting a folder link.